**Q: Regex validation or allowed-value lists in clinical-note-extract. Supported?**

Both are, as kinds of `check`, the optional schema key that tells the validation pass how to test an extracted value. In this skill from Anthropic's anthropics/healthcare repository, the `pattern` check takes a `regex` parameter and flags a `value` that doesn't match it. The `enum` check takes a `values` parameter and flags a `value` that is not in the list. One caution applies to `enum`: the extraction worker reads the whole schema, so don't put candidate answers in `values` if the worker shouldn't see them.